An account manager wants to email a customer saying their Claude requests now get zero data retention (ZDR). That email has to wait for four things: ZDR access has been turned on, the company has recorded that this customer is eligible, it has marked the customer as eligible, and it has moved the customer's traffic. If any one is missing, the message is premature. On Claude Platform, Claude Platform on AWS and both Anthropic-managed and Google-managed Claude Models on Google Cloud, this rule belongs to the third setup step, **Check eligibility and move traffic**.